**Reading the live translation screen in Claude**

*Two languages on screen. Which part is mine?*

Yours is the lower one. During a live translation in the Claude mobile app, the other person's language is at the top of the screen and your language is below it. If you speak English and are talking with someone who speaks French, French sits at the top and English underneath.

Live translation is the feature in which two people share one phone while Claude shows each translation and says it aloud. It is in beta on Pro, Max, and Ultra plans, in Claude for iOS (iPhone only) and Claude for Android.